**Which cached portion does a follow-up message to Claude reuse?**

The longest one available. A coding chat that has been cached turn by turn has stored progressively longer runs of blocks. When the next message comes in, the system looks up the longest run cached so far and resumes from it automatically. Context carries across the conversation, and content already handled is not processed a second time. This lookup is part of prompt caching in the Claude Messages API, where `cache_control` on the last block of each turn's last message enables it for multi-turn conversations.